The digits `20251001` show up in several cloud identifiers for Claude Haiku 4.5, and the characters around them reveal the platform. Joined by a hyphen with nothing else added, as in `claude-haiku-4-5-20251001`, the ID fits Claude Models on Google Cloud (Anthropic managed). Joined by an at sign, as in `claude-haiku-4-5@20251001`, it fits the Google managed offering. Wrapped in a prefix and a version suffix, `global.anthropic.claude-haiku-4-5-20251001-v1:0` is the ID for Amazon Bedrock (bedrock-runtime).